An IT lead is writing an internal FAQ before rolling out Claude in Google Docs. His company once changed how long its Claude data is kept, and he drafts a line saying the same period applies here. That line would be wrong.

For Claude for Google Workspace, the beta sidebar in Google Docs, Sheets, and Slides, inputs and outputs are deleted from Anthropic's systems within 30 days. The exceptions are described in the help article "How long do you store my organization's data?". The extension does not inherit custom data retention settings that an organization may have set. His FAQ should state the 30-day period, point readers to that article for the exceptions, and say that the company's custom setting does not carry over to the extension.